A Connector Request Block can come back from the beta Connectors API with nothing but an `id` set for its connector. This happens when the connector directory does not show the listing to the Claude Enterprise organization. The fields in question belong to the block's `directory_connector` object, which also defines `name`, `description`, `directory_url`, `url` and a `type` whose value is always `directory_connector`.